# Decision Guide: Choosing a Token or Certificate Endpoint in the Tunnels API

This guide matches tasks to endpoints in the Claude platform's Tunnels API. The API is in research preview, requires the `anthropic-beta: mcp-tunnels-2026-06-22` header, and may change without a deprecation period. In the paths below, `{tunnel_id}` stands for a tunnel's identifier and `{certificate_id}` for a certificate's identifier.

**Which path family is the newer one?** The `/v1/tunnels` endpoints are. They supersede the Admin API endpoints at `/v1/organizations/tunnels`. The Admin API endpoints remain available during a migration window.

**Is the task about a tunnel's token?** Choose between two endpoints, and use POST for either.

- To reveal the token, call Reveal Tunnel Token at `POST /v1/tunnels/{tunnel_id}/reveal_token`.
- To rotate the token, call Rotate Tunnel Token at `POST /v1/tunnels/{tunnel_id}/rotate_token`.

**Is the task to add a certificate or to see a tunnel's certificates?** Use the `certificates` path directly under the tunnel, and let the method select the operation.

- Create Tunnel Certificate is `POST /v1/tunnels/{tunnel_id}/certificates`.
- List Tunnel Certificates is `GET /v1/tunnels/{tunnel_id}/certificates`.

**Is the task about one existing certificate?** Include both identifiers in the path.

- Get Tunnel Certificate is `GET /v1/tunnels/{tunnel_id}/certificates/{certificate_id}`.
- Archive Tunnel Certificate is `POST /v1/tunnels/{tunnel_id}/certificates/{certificate_id}/archive`.

As an example, a request to archive a certificate uses this method, path and beta header:

```
POST /v1/tunnels/{tunnel_id}/certificates/{certificate_id}/archive
anthropic-beta: mcp-tunnels-2026-06-22
```